**`$env:CLAUDE_PROJECT_DIR` and `${CLAUDE_PROJECT_DIR}` in PowerShell hooks**

`$env:CLAUDE_PROJECT_DIR` and `${CLAUDE_PROJECT_DIR}` both reference the project root in a shell-form command of a Claude Code PowerShell hook on Windows. Path placeholders such as `${CLAUDE_PROJECT_DIR}` work inside double-quoted strings. They fail inside single-quoted strings, because PowerShell doesn't expand variables there. The bare `$CLAUDE_PROJECT_DIR` spelling is not valid for this purpose.

```json
{
  "type": "command",
  "shell": "powershell",
  "command": "& \"$env:CLAUDE_PROJECT_DIR\\.claude\\hooks\\check.ps1\""
}
```